Turning on 30-day retention for a Workspace in a zero data retention organization is reversible, except for a Workspace that uses customer-managed encryption keys, where retention can't be switched off. Reversing it can also cost something: any program on the Workspace that requires retention is removed. The control for switching it off is in the Claude Console at platform.claude.com/settings/privacy, the Data retention page.